**One clause, three requirements, three rules**

A prose clause can pack several demands into a single paragraph. Clause 1.1 of the fictional ad policy in the Claude Cookbook content moderation guide asks for audience targeting at 21+, a responsible-drinking message, and no person who looks under 25; it is an illustration, not a real requirement. In the guide's sample compile, Claude split it into separate rules and distinguished them by letter: `1.1a_alcohol_targeting_21`, `1.1b_alcohol_responsible_message` and `1.1c_alcohol_no_under_25`.